**Design note: how long can a wrapped MCP call stay hung?**

A team is porting its self-hosted worker for Claude Managed Agents (beta) from the TypeScript SDK to the Go SDK. The worker runs tool calls in the team's own sandbox, and several tools come from a wrapped MCP server, which the worker calls through an MCP client. Neither version sets a timeout on that client, so a hung call ends in an error tool result only when a fallback limit, called a backstop, fires.

| Worker | What ends a hung MCP call | Wait |
| --- | --- | --- |
| Current, TypeScript | The default request timeout of the MCP SDK | About a minute |
| Planned, Go | The tool call limit of the worker | 325 seconds |

**Consequence.** After the port, the agent waits more than five times as long for the error result of a hung call. On-call engineers who are used to errors arriving within about a minute could misread a three-minute wait on the Go worker, which is still inside its 325-second limit.

**Decision.** The Go worker gets an explicit timeout on its MCP client before it replaces the TypeScript worker.

**Runbook addition.** The runbook keeps hung MCP calls apart from custom tool calls that never return. For the latter, engineers look for a session in the `idle` state whose stop reason is `requires_action`. They then ask two questions: whether the call needs the team's tool confirmation, and whether any worker or client serves that tool at all. A pending confirmation or an unserved tool accounts for that state on a custom tool call.